**Was a credential sent through a Claude Tag setup link approved?**

A setup link in claude.ai lets a person submit a Claude Tag credential for approval, and the Activity Feed shows each step, provided that the Compliance API is on. An approval is recorded as `ccr_agent_proxy_provisioning_link_enabled`, so search for "enabled" rather than "approved". A rejection is recorded as `ccr_agent_proxy_provisioning_credential_rejected`. The submission itself appears as `ccr_agent_proxy_provisioning_link_submitted`. The related Claude Tag API is a beta that only Claude Enterprise organizations can use.